**Q: Gateway returns `500` when the provider rejects thinking blocks. Claude Desktop on 3P, current version. Does the session recover?**

No. In Claude Desktop 18.19841.1 or later, if your LLM gateway turns the provider's thinking-block rejection into a status code other than `400` or `422`, such as `403` or `500`, the user sees the error. Each later message in that conversation then fails the same way. The result is identical when the gateway delivers the error inside a response stream that started with `200`.

This rejection occurs on models with preserved thinking. Pass the provider's status code and error body through unchanged, and the session removes the earlier thinking blocks, retries, and shows the user only the reply.